Size and need decide whether an MCP (Model Context Protocol) tool should point to content or inline it, according to the tool-design reference of Anthropic's `build-mcp-server` skill (`mcp-server-dev` plugin). If the payload is large, or the client might have no use for it, the client should be left to choose whether to fetch it, which calls for a `resource_link`. If the content is both small and always needed, it belongs in the result itself as an embedded `resource`.

```
{ type: "resource_link", uri, name?, description? }            // large, or maybe not needed
{ type: "resource", resource: { uri, text|blob, mimeType } }   // small and always needed
```